**I'm rebuilding conversations from Inference hooks payloads for our logs. What assumptions will break my renderer?**

Three common ones fail. Inference hooks, a Claude Enterprise feature, send your AI security server messages whose `role` is `user` or `assistant`, and the shape is looser than a chat view suggests.

First, a `user` message may not be typed text: tool results sit under the `user` role, matching the public Messages API content model. Second, roles may not alternate, because a turn whose blocks are all excluded is omitted entirely. Third, a tool call may have more than one result. With async tools, an application can answer a call right away and send the output later, producing several `tool_result` blocks that share one `tool_use_id`.